A plant controller had not finished working out overhead when the plant was set up, so he recorded a stand-in figure along with the assumption behind it. Now an estimator wants to know whether jobs can be priced on it.

They can. In the quote-build skill of Anthropic's Claude for Manufacturing plugin, a placeholder is a rate and it prices the job, provided the plant recorded it at onboarding in the `## Plant context` block as a marked placeholder with its assumption.

Every line it touches, and the cost sheet as a whole, is labelled **"placeholder rate — not confirmed"**. The placeholder goes on the assumptions list by name. The gaps list also names it but never gives its value. The skill regards running on a placeholder as an expected state. Any rate that the model supplies itself, from a benchmark or a lookup, is still refused.